**What is the webapp-testing skill in Anthropic's skills repo for?**

It is a toolkit for interacting with and testing local web applications using Playwright, the browser automation library. The skill lives at `skills/webapp-testing/SKILL.md` in the anthropics/skills repository on GitHub. A skill, in Anthropic's sense, is a folder of instructions, scripts and resources that Claude loads dynamically for specialized tasks.

The description of webapp-testing lists four kinds of work that it supports: verifying frontend functionality, debugging UI behavior, capturing browser screenshots and viewing browser logs. Its stated scope is local web applications.